The MethodSeal plugin in the Claude marketplace lists two included components. The first is named "experiment" and is described as a "Hashed/sealed experiment workflow framework." The second is a PreToolUse hook, which runs before a tool call. MethodSeal as a whole lets a user pre-register a methodology and hash-seal it, and its pre-tool-use hook blocks edits to the frozen files unless the change is logged in the open first.